**PCM audio in the Zoom Video SDK for Linux**

PCM 16-bit mono is the raw audio format described in the Linux Video SDK guide of the partner-built Zoom plugin, part of Anthropic's knowledge-work-plugins repository. Its sample rate is 32000 Hz, or 32 kHz. Each sample has a bit depth of 16 bits, and there is 1 channel. The audio is handed over in a `char*` buffer, and that buffer holds signed 16-bit integers.